**Briefing: the "Agents that remember" workshop at Code with Claude**

"Agents that remember" is a Code with Claude workshop on giving a Claude agent memory that lasts from one session to the next. It runs for 45 minutes.

**The problem.** The workshop's description opens with this sentence: "Every time you close a session, your agent loses everything it learned." Whatever the agent worked out during one session is, on this account, gone when the next session begins.

**The work.** Participants carry out two tasks in order. They first wire persistent memory onto a Claude agent, meaning memory that survives the close of a session. They then use Dreaming, which the description presents as the means to batch-consolidate past transcripts into structured recall. The input to Dreaming is the agent's earlier transcripts, it consolidates them in a batch, and the output is recall in a structured form.

**The stated outcome.** The description names two results that participants are to have by the end of the 45 minutes. One is an agent that remembers across sessions. The other is knowing how to set up the same arrangement for their own agents, so the workshop is meant to apply beyond the agent used in the exercise.